**Where do I get the value for pinning an Agent Skill version, and can I store it as a number in YAML?**

There are two places to find it in the Claude API. The response from creating a Skill version contains the ID, and the List Skill Versions API also gives you version IDs. With the Python SDK, `new_version.id` below is the value to put in the `version` field of the Skill's entry in the Messages API `container` parameter:

```python
import anthropic
from anthropic.lib import files_from_dir

client = anthropic.Anthropic()

new_version = client.skills.versions.create(
    skill_id="skill_01AbCdEfGhIjKlMnOpQrStUv",
    files=files_from_dir("financial_skill"),
)
print(new_version.id)
```

Don't store it as a number. A Skill version ID is always a string, so wrap it in quotes in JSON or YAML, even when it appears to be numeric.